A status page inside a board-game publisher shows a green "no code access" badge whenever a team's Claude setup in Slack names zero GitHub repositories. The check behind it reads the team's Claude Tag Bundle, which can give Claude access to repositories wherever it is attached in Slack, using the Python SDK:

```python
client = anthropic.Anthropic()

result = client.beta.organization.claude_tag.bundles.repositories.retrieve(
    "capp_011CZkZjLP1cWxj5EtMmdgbq"
)
nothing_listed = not result.repositories and not result.read_only_repositories
```

The badge claims too much. `repositories` is the write access list and `read_only_repositories` is the read-only list, but a Bundle with both empty can still hold access that they leave out. Access to a personal account's repositories is one example. An accurate label would be "no repositories listed".

This call is part of the Claude Tag API, a beta that only Claude Enterprise organizations can use.